**Approval handler never fires with async tools**

My code listens for `session.status_idle`, then approves whatever is pending. With async tools in my Claude Managed Agents session, calls sit unanswered. What am I missing?

**Answer:** The idle event is the wrong trigger here. In a Claude Managed Agents (beta) session with async tools, `session.status_idle` might never come. The agent's other work can continue while a call waits for confirmation.

React to the tool-use event itself. When an `agent.tool_use`, `agent.mcp_tool_use`, or `agent.custom_tool_use` event arrives with `evaluated_permission` set to `"ask"`, answer the call using that event's ID. Send a `user.tool_confirmation` with the ID in `tool_use_id` and `result` set to `"allow"` or `"deny"`.